When the hours or listing details shown on a Google Business Profile need changing, the update can be made from Claude by way of Windsor.ai. The Claude marketplace entry that describes this capability is for Windsor.ai for Social Media, a plugin that publishes and manages organic social media across several platforms.